**The `scope` field of a retrieved API key**

`scope` is an object in the example response of Retrieve API Key, the endpoint of Anthropic's Admin API that returns information about one API key and requires an Admin API key. In that example it ties the key to a workspace: `type` is `"workspace"`, and `workspace_id` holds an ID that starts with `wrkspc_`.

```json
"scope": {
  "type": "workspace",
  "workspace_id": "wrkspc_01AbCdEfGhJkLmNpQrStUvWx"
}
```